**Exit code handling in log-wrapper.sh**

log-wrapper.sh, the example bash script in Anthropic's article on configuring Claude Code hooks, returns the wrapped tool's exit code as its own. After piping the hook's input (`$INPUT`) to the real command (`$1`), it saves that command's exit code with `CODE=$?`, writes it to the log file (`$LOG`, set to `~/.claude/hooks.log`) as "Exit: $CODE", and finishes with `exit $CODE`.

```bash
echo "$INPUT" | "$1"
CODE=$?

echo "Exit: $CODE" >> "$LOG"
exit $CODE
```